Output filtering, according to Anthropic's guide "Zero Trust for AI agents", prevents agents from leaking sensitive data or producing harmful content. The guide's justification is that even well-secured agents can be manipulated. The outputs that result can potentially expose credentials, reveal confidential information, or enable social engineering attacks.